`ImageBlockParam::from_bytes` in the Claude API Rust SDK (beta) turns raw image bytes and a media type into an image block, and the SDK handles the base64 encoding. This user message pairs a PNG with text:

```rust
MessageParam::user([
    ImageBlockParam::from_bytes(bytes, Base64ImageSourceMediaType::Png).into(),
    ContentBlockParam::text("..."),
])
```

`DocumentBlockParam::from_pdf_bytes(bytes)` is the matching constructor for a PDF, which is encoded for you too.